**The freee plugin for Claude**

The freee plugin is an entry in the Claude marketplace, found at claude.com/marketplace/plugins/freee-connector. It connects freee's products to Claude. The listing sums up its function in one English line: "Draft, register, and analyze data across freee products". Users reach these functions through natural conversation, describing what they need to Claude. The page describes the plugin in both Japanese and English and carries an "Add to Claude" link.